An office manager at a small architecture firm gets the same question from several colleagues: can they talk to Claude out loud, or is that reserved for a pricier subscription or a particular device? One has a Free account on an Android phone, another uses a Team seat on a laptop, and a third wears an Apple Watch.

All of them can speak with Claude. Voice mode, the feature for spoken conversations with Claude, is available on every plan: Free, Pro, Max, Ultra, Team, and Enterprise. It runs on Claude Mobile (iOS and Android), on Claude Desktop, and on the web. The laptop user should know that voice mode is built to work best from a phone, so the mobile app is the better place to try it first. The third colleague can also talk with Claude from the Apple Watch.